**The Claude Office add-in's chat history limit**

Chat history in the Claude Office add-in keeps the 50 most recent chats per app, and it drops the oldest automatically when storage runs low. Older conversations can therefore disappear without any action by the user or an administrator. For that reason, Anthropic's `claude-for-msft-365-install` plugin lists "Old conversations matter" as one of the situations in which to export a copy of the add-in's data with its export scripts.